`runner.PushMessages(...)` exists on the tool runner (beta) in Anthropic's C# SDK as the way to take over from the loop, meaning that your code sends the assistant message and tool results itself. It does not stop the tool function: whatever Claude requested still executes. An approval gate in C# therefore goes in the tool's `Run` method, which returns a "user declined" result when approval is refused.

```csharp
runner.PushMessages(...)
```